While setting up phone alerts for a community theater's stage crew, a volunteer keeps running into an unfamiliar word and is unsure what he is supposed to create before any alert can be sent.

The word is "vybit." On the Vybit notification platform, a vybit is a notification endpoint. The Vybit Notifications plugin in the Claude marketplace integrates Claude with that platform and lets Claude create and manage vybits and trigger push notifications with custom sounds. For the volunteer, those are two separate jobs: setting up and maintaining the endpoint, and firing a notification. The plugin's tool names reflect the split, with `vybit_create`, `vybit_update` and `vybit_delete` alongside `vybit_trigger`. He might ask Claude to create a vybit for intermission calls and later ask it to trigger a notification with a custom sound.